The privilege-log-review skill in Anthropic's claude-for-legal litigation-legal plugin warns that its own review output needs protecting. The review reads log entries and underlying documents that are by definition privilege-candidate material, and the output inherits that status. It should be kept with privileged materials, marked appropriately and not circulated outside the privilege circle, because distributing it can itself waive protection.